**What about my server's configuration affects agent definitions and delegation?**

*I've built agents on hosted Managed Agents for a while. Now I'm defining one on a self-hosted Claude Managed Agents server, and it will pass subtasks to other agents. What's outside my control as the agent author?*

Two things come from the server rather than from your code. First, when you set the agent's model, system prompt and versions, some fields depend on the inference provider that the server uses, so learn which provider that is before you reuse a hosted definition. Second, for multiagent orchestration, where an agent hands work to other agents, the server's settings can limit dynamic workflows or turn them off. Ask whoever runs the server about both.